**New here. What's a "workflow run" in Managed Agents, and how do I know when one begins and when it's truly over?**

In Claude Managed Agents (beta), a workflow run is background work that the session's agent starts. Its progress shows up on the session event stream as `workflow_run.*` events, and two of them mark the boundaries.

The created event, `BetaManagedAgentsWorkflowRunCreatedEvent`, is emitted once per run, before the run's other `workflow_run.*` events. The ended event, `workflow_run.status_ended`, is also emitted once per run, and it is the last of the run's `workflow_run.*` events. You can start tracking a run when the created event arrives and close your record of it on `workflow_run.status_ended`.